**Decision guide: which questions suit a Wolfram Alpha tool for Claude?**

A developer who wants Claude to answer from computed results can start from the Claude Cookbook recipe "Using the Wolfram Alpha LLM API as a tool with Claude" (April 3, 2024). It uses the `anthropic` Python SDK, sets the model to `claude-haiku-5-5`, and needs a Wolfram Alpha App ID. Its `wolfram_alpha` tool is described to Claude as useful for "mathematical calculations, scientific data, and general knowledge questions", and the example usage tries one question of each kind.

**If the need is general knowledge**, look at the question about the 5 largest countries by population. Claude's answer ranked India, China, the United States, Indonesia and Pakistan.

**If the need is mathematics**, look at the square root of 1764. Before calling the tool, Claude reasoned that `wolfram_alpha` was relevant because a calculation was being requested, and that the user's words already provided the one required parameter, `search_query`.

**If the need is scientific data**, look at the Earth–Mars distance. Claude's reasoning noted that the tool can provide data such as astronomical distances and that no further information was needed to fill `search_query`. Wolfram Alpha returned a section labeled "Current result" with 2.078 au (astronomical units), along with unit conversions and a light travel time of 17 minutes. Claude stated this as the current distance in three units: 2.078 au, 3.109×10^8 km and 193.2 million miles. The 2.078 au figure belongs to that recorded run; the same result gave an average distance of 1.7 au.

The recipe's prompt explicitly asks Claude to use the Wolfram Alpha tool for each question.